**Checklist: what to write down before a Claude cost-reduction search spends money**

Fill in each item in the plan for an eval-driven search whose goal is lower cost at equal or better quality.

1. **Audit status.** Record that both halves of the audit are complete: the prompt has been through the `prompt-audit` procedure, and the request parameters have been compared with the current Claude API surface.

2. **Axes.** List the model tiers as rows in order of capability, and the effort notches as columns from low to high.

3. **Quality floor.** State the passing score in advance. Cells that meet it are expected to occupy the upper-right part of the grid, so the search looks for the cheapest passing cell close to the lower-left edge of that area.

4. **The assumption the search depends on.** Name it explicitly: at a fixed effort level, a higher tier gives higher quality. The staircase walk, which traces the edge of the passing area without running every cell, rests on this claim. It held in every pair measured so far. If it bends on your workload, the walk prunes the wrong cells.

5. **Confirm run.** Register it ahead of time. Catching a mis-prune caused by item 4 is part of its purpose.

6. **Frontier tier.** If a tier exists above the default top row, list it outside the grid as a probe of attainable quality. It has repeatedly cost more than the top row at medium effort, and about 7× the eventual winner in one measured migration. Note that a cost-plausibility screen makes the final call for this workload.